**Q: Which analytics charts break out the unified experience? I can't find any spend chart at all on our Team plan.**

In the analytics dashboard, "Chat and Cowork unified", the label for the new unified Claude experience, can be picked in two charts: Active members and Spend by model. Total spend also shows it as its own line. Spend charts appear only if usage credits are on for your organization, so check that first if you see none. Usage credits are what let work beyond a member's seat allowance be billed at standard rates, up to any organization-wide spend limit set in Organization settings > Usage.